A transactional paralegal has a stack of supplier contracts and the same handful of questions for each one: who the parties are, how the agreement ends, which law governs it. Reading them one by one and copying answers into a spreadsheet would take days. The Clio plugin for Claude reviews documents at scale by asking the same questions across a set of contracts or filings. The result is a review table with one row per document and one column per question, so each contract gets its own line and each question its own column. She can scan down a column to compare every contract on one point. The plugin requires Clio Work, and its tools include `read_review_table`.